**Connecting Claude Code to a project's data layer**

Query and schema tools for PostgreSQL or MySQL come from a Database MCP server. Inspecting a live deployment, running queries and mutations, and managing env vars and logs are what Convex MCP provides for projects on Convex. Direct database operations on a Supabase project go through Supabase MCP. MCP servers are external tool integrations, and these three are the data-backend recommendations of the `claude-automation-recommender` skill, which Anthropic includes in the claude-code-setup plugin.